The Dovetail plugin on the Claude marketplace, which connects a user's customer intelligence to Claude, provides nine tools. Its listing names them in this order:

- `get_project_highlights`
- `get_project_insight`
- `get_insight_content`
- `list_project_insights`
- `get_data_content`
- `get_project_data`
- `list_project_data`
- `get_dovetail_projects`
- `search_workspace`

Six of the Dovetail tool names begin with `get_`, two begin with `list_`, and one begins with `search_`.